**Design note: treating a headless plan as a reviewable document**

Plan mode (`permission_mode="plan"`) makes an agent produce an execution plan without acting on it. The Claude Cookbook chief of staff notebook (published September 12, 2025, Python Claude Agent SDK, model `claude-opus-5-5`) cautioned that the feature still needed to be fully adapted for headless SDK applications. Its helpers make three design choices.

**Look in three places.** Because an agent can deliver a plan as text in the message stream, as the input of a Write tool call, or as a file in Claude's internal plan directory, the notebook has an extractor for each.

**Limit what the directory can supply.** The internal directory is `~/.claude/plans`, and plans there are read from `*.md` Markdown files. `extract_plan_from_claude_dir` orders them by modification time and opens just the newest. It gives up with `(None, None)` when the directory does not exist, when it contains no plan files, or when the newest is older than `max_age_seconds`, which is 300 seconds (5 minutes) by default.

```python
plan_files = sorted(
    glob_module.glob(os.path.join(os.path.expanduser("~/.claude/plans"), "*.md")),
    key=os.path.getmtime,
    reverse=True,
)
if not plan_files:
    return None, None
most_recent = plan_files[0]
file_age = datetime.now().timestamp() - os.path.getmtime(most_recent)
if file_age > max_age_seconds:
    return None, None
```

**Label the saved copy.** The `save_plan_to_file` helper opens each file with a title and lines for Created, Prompt, Model and Plan Source, the last naming where the plan was extracted. It closes with a status note, so a stakeholder knows that nothing has been carried out yet.

```python
f.write(f"# {title}\n\n")
f.write(f"**Created:** {datetime.now().strftime('%Y-%m-%d %H:%M:%S')}\n")
f.write(f"**Prompt:** {prompt_summary}\n")
f.write(f"**Model:** {model_name}\n")
f.write(f"**Plan Source:** {plan_source}\n\n")
f.write("---\n\n")
f.write(plan_content)
f.write("\n\n---\n\n")
f.write("*This plan was generated in plan mode and has not been executed.*\n")
```